Anthropic's eval-audit-and-sweep skill has two related audit checks, "Multiple trials with variance reported" and "Statistical power for the question being asked". The first asks whether the harness can run the same task set several times (three or more is common) and report the spread, since differences smaller than the run-to-run spread are not meaningful. The second gives a rough heuristic: a pass-rate difference needs to be several multiples of the run-to-run standard deviation before it is worth acting on. If the user cares about 2-point differences and the noise floor is 5 points, Claude should say so before any sweep.